**What `ClaudeSDKClient.query()` accepts as a prompt (Python Agent SDK)**

The `query()` method of `ClaudeSDKClient` in the Python Agent SDK takes either a string or an async iterable of user message dicts. The iterable form allows the prompt to be assembled at send time, and it also allows content blocks such as images. An async generator serves as the iterable: call it and pass the result to the method.

```python
import asyncio
from claude_agent_sdk import ClaudeSDKClient


async def message_stream():
    yield {
        "type": "user",
        "message": {"role": "user", "content": "Analyze this reading: Humidity: 60%"},
    }


async def main():
    async with ClaudeSDKClient() as client:
        await client.query(message_stream())
        async for message in client.receive_response():
            print(message)


asyncio.run(main())
```